Connector Requests record that members of an organization asked for a directory connector, and the Claude API's beta Organization reference has three endpoints for reading them. The first lists the organization's Connector Requests, most recently requested first. The second retrieves the request for one directory connector. The third lists the members who asked for that connector, with one entry per request and the newest first.

```
GET /v1/organizations/connector_requests
GET /v1/organizations/connector_requests/{directory_connector_id}
GET /v1/organizations/connector_requests/{directory_connector_id}/requesters
```